A front-end developer used to log in to his staging site every morning in the browser inside the Code tab. One day he reopened the app and was still logged in, and a task he started later was logged in too.

Claude Desktop v20.10192.0 (2026-12-29) made this change for third-party (3P) deployments. The built-in browser in Code sessions on the user's computer kept users signed in to websites after they quit Claude, and it shared those sign-ins with their tasks. If he wants a fresh login each day, for instance to test the sign-in page, he sets Keep cookies to Until quit, which stopped this behavior. Until quit stayed the default in HIPAA-ready organizations, so users there saw no lasting sign-ins by default.